Safety screening metadata is derived from the automated safety scans that Anthropic runs, and it holds no conversation content. Examples are pattern identifiers and match indicators. For a customer who uses customer-managed encryption keys (CMEK), the encryption on this metadata is Anthropic-managed, so the customer's key does not control it. If the customer later revokes the key, the metadata remains readable.